What is the least a request has to say? A developer prototyping a learning feed for an orchestra's administrative staff wants a first result quickly, and later a feed with the most recently changed Claude course records on top.

Every parameter of the Admin API call for Claude Academy enrollments is optional, so the bare request is valid:

```http
GET /v1/organizations/academy/enrollments
```

With nothing set, `order_by` is `created_at` and `order` is `desc`, which puts the newest first-time enrollments at the top.

For the feed, switch the sort field to `updated_at`, the only other value that `order_by` takes:

```http
GET /v1/organizations/academy/enrollments?order_by=updated_at
```

Adding `order=asc` reverses either sort. When fetching later pages with `page`, send the same order again.